Cyera VP of AI Steve Klementowski ran a direct-message (DM) triage workflow built on Claude, as reported in Anthropic's Cyera case study. The workflow reads his Slack messages and checks whether he has already replied. It then researches his calendar, Google Drive, Notion, past call recordings and Snowflake, and drafts responses that he sends with a click. The case study put the savings at up to 30 minutes per run.